`message.stop_reason` is the first field that a Claude ticket classifier should inspect once a response arrives from `client.messages.create(...)`. The value `"refusal"` means that Claude declined the request, and such a response has no complete text to parse. The test therefore belongs ahead of any code that reads text from `message.content`. In Anthropic's Python deployment example for ticket routing, a refusal ends the function with a `RuntimeError`:

```python
if message.stop_reason == "refusal":
    raise RuntimeError("Claude declined to classify this ticket.")
summary_and_intent = next(
    (block.text for block in message.content if block.type == "text"), ""
)
```